Devon, an IT administrator at a nonprofit, sent a delete request to take a service account out of the organization's default workspace. The response was 200, he marked the ticket done, and a colleague later noticed that the account was still a member.

This is how the Claude API's Remove Workspace From Service Account endpoint (`DELETE /v1/organizations/service_accounts/{service_account_id}/workspaces/{workspace_id}`) treats that case. A service account's membership in the default workspace can be implicit, as opposed to recorded in an explicit row. A DELETE against the implicit default-workspace membership returns 200 but is a no-op: nothing changes, and the membership persists.

So a 200 from this endpoint does not prove that the service account was removed. The `service_account_id` and `workspace_id` in the response are simply the IDs named in Devon's request, and his script should not report the default-workspace case as a completed removal.